An architect reviewing a concert-venue booking tool proposes email as the backup: if Anthropic's bucket alert never reaches the server, an admin will at least get a message. Two cases show why polling the bucket belongs in the design too.

The alerts are `external_storage.failed` and `external_storage.recovered`, organization webhook events (beta, Claude API) about customer-owned storage.

First, if buckets at several organizations, this one included, start failing on the same day, both events and the emails might be missed. The bucket's `status.healthy` is usually `false` then.

Second, the default workspace's encryption key might fail while it encrypts the endpoint's name, description, or signing secret. Every event might then be missed until the key works again, though `status.healthy` stays up to date.

That field comes from `GET /v1/organizations/external_storage/{external_storage_id}`, sent with the `anthropic-beta: efs-2026-10-01` header.